**Review comments on a proposal to adopt Claude Haiku 5.5 subagents**

*Draft claim: "Claude Haiku 5.5 subagents save 32% and lose 4.2 points of pass rate."*

**Name the configuration.** Those numbers describe one setup on Anthropic's internal coding benchmark, run on Claude Managed Agents: a Claude Opus 5.5 orchestrator at `medium` effort, Claude Haiku 5.5 subagents at `medium`, and a 113-word delegation prompt as the orchestrator's system prompt. It passed 67.9% of attempts at $3.27 USD each, and the comparison is with Claude Opus 5.5 alone at `medium`. The draft should also show the setup with no added prompt, which passed 68.8% at $3.35 USD, for 30% less cost and 3.3 percentage points fewer passes.

**Qualify the saving.** The agents' tool calls went through an extra check belonging to the evaluation's safety setup, and the reported costs omit it. Counting that check lowers the saving with the delegation prompt from 32% to 27%, with an interval of 25% to 30%.

**Qualify the loss.** The evaluation voided an attempt, and scored it as a failure, when it could not confirm that its safety checks saw every step. Only subagent configurations had voided attempts. The delegation-prompt setup had 72 out of 2,010, with 57 in a single run. Two adjustments narrow the 4.2-point gap:
- Repeating that setup's part of the affected run gave a gap of 3.6 points.
- Instead removing, on both sides, every attempt that a safety check stopped or the evaluation voided gave 1.7 points.

**Suggested wording.** State that the evaluation's own rules explain some of the pass-rate loss, though not the whole of it, and give both the 32% and 27% savings.